A student about to call a client, or taking over a case mid-semester, can print the latest log entries, five unless another number is wanted, with `--read`. For a condensed view, `--summary` returns a single paragraph on the last contact, the entry count, the common medium, the student's open action items and communications left unanswered, and the `/semester-handoff` and `/status` skills draw on it. Both flags are modes of `/client-comms-log` in Anthropic's legal-clinic plugin (GitHub repository anthropics/claude-for-legal).